**Q: Who makes the What If the Lookout Built This plugin, and what do you actually get when you add it?**

What If the Lookout Built This is made by Lex from SigmaStudioz. It is listed in the Claude marketplace at claude.com/marketplace/plugins/what-if-the-lookout-built-this, where the page offers an "Add to Claude" link. The plugin includes a single item, a skill named what-if-the-lookout-built-this, so the skill shares its name with the plugin. The listing describes its purpose as finding the early-warning signal before the damage lands and giving a plain-verdict review when a user asks to have the Lookout take a look.